**I've confirmed I'm using my university account and picked the right option, but Claude's Microsoft 365 sign-in still fails. Is there anything on the Microsoft side I should look at before I keep retrying?**

For a work or school account, two more checks sit on the Microsoft side. Verify that your Microsoft 365 license is active, and review your organization's third-party app policies.

It also helps to confirm that the Microsoft 365 connector has been set up for your organization, since work or school accounts depend on that. On every Claude plan, a Microsoft Entra Global Administrator approves the connector for the Microsoft organization. On Team and Enterprise plans, an Owner or Primary Owner also adds it in Claude.